**User profiles in the Anthropic PHP SDK, versions 0.45.0 to 0.49.0**

User profiles support in the Anthropic PHP SDK grew over three releases. `order_by=name` arrived in version 0.45.0 (2026-08-31) and sorts the user profile list by name. Version 0.48.0 (2026-09-10) added the `user-profiles-2026-09-04` beta value and `external_user_details`. Version 0.49.0 (2026-09-15) added a `workspace_id` parameter to the user profiles methods.